At the end of the quarter, a marketing analyst at a chain of gyms has to tell his director whether three rounds of WhatsApp promotions were worth the money. On his desk are exported files, figures copied from a dashboard, a count of the memberships that followed, and the bills for sending the messages. He needs them read together.

That is the job of `whatsapp-campaign-reporting`, one of the skills in WhatsApp Business Skills, the plugin that Automations.app offers in the Claude marketplace. The plugin's listing says that this skill analyzes WhatsApp Business messaging campaigns using four kinds of material: exports, dashboard metrics, conversions and cost data. The analyst's files line up with that list, with the new memberships serving as his conversions. He adds the plugin through the "Add to Claude" button on its marketplace page.